**Q: I've built plenty of cursor pagination, so I wired a "previous page" button to `before_id` on the Claude API's organization webhooks list. It doesn't give me the preceding page. Bug?**

That is the defined behavior. On the beta endpoint `GET /v1/organizations/webhooks`, `before_id` takes a webhook endpoint ID as a cursor and returns the first `limit` endpoints that come before it in list order. It does not return the `limit` endpoints just before the cursor. Suppose the list holds 50 endpoints, the cursor is the 41st, and `limit` is 10. You receive endpoints 1 through 10, not 31 through 40. The meaning of `has_more` narrows too: with `before_id`, only endpoints before the cursor count toward it.